To find out why Claude Code took another turn toward a completion condition, look at the evaluator's reasoning, which is available in two places. Each verdict from that checking model appears in the transcript, and Ctrl+O reveals the reason for it. The latest reason is also part of the status view, where it indicates what Claude is aiming at next. Both are available during an active `/goal`.